**Decision Guide: Which Part of the Airwallex Plugin for Claude Fits the Job**

The Airwallex plugin in the Claude marketplace covers several kinds of work. The questions below match a task to the capability or tool names that its listing gives.

**Is the task about writing or fixing an Airwallex integration?** The relevant capability is documentation. Airwallex's listing says that users can build and debug their integration by connecting Airwallex's documentation to Claude, which allows Claude to implement integration best practices.

**Does the task involve a billing invoice?** Five tools carry "invoice" in their names. `create_billing_invoice` and `finalize_billing_invoice` refer to the invoice as a whole. The entries on an invoice, called line items, have three tools of their own: `add_billing_invoice_line_items`, `delete_billing_invoice_line_items` and `list_billing_invoice_line_items`.

**Is someone being set up to receive payments?** Such a recipient is a beneficiary, and the plugin lists three tools under that word. `list_beneficiaries` and `get_beneficiary_schema` are named as lookups, and `create_beneficiary` is named for adding a new one.

**Does the task concern cards?** The Airwallex plugin lists `create_cardholder` for the holder, `create_card` for the card and `activate_card` for activation, each as a separate tool.

**Is a payment link what is wanted?** The matching name is `create_payment_link`.

The first question differs from the others in kind. It concerns Claude drawing on Airwallex's documentation during development, whereas the invoice, beneficiary, card and payment link questions each point to named tools in the plugin's tool list.